**Streaming audit events and reading cost data by API in Claude for Government**

Sending audit events from all of a tenant's organizations, plus activity at the tenant level, into a SIEM or log management system takes an API key. So does pulling usage and estimated cost across organizations. Claude for Government tenant administrators issue and revoke these keys on the **Admin API keys** tab of the tenant admin portal. If the tab reads **Compliance API keys** instead, audit event streaming is the only thing its keys do.